**I've always budgeted Claude context at about three quarters of a word per token. Does that hold for the newer models?**

That ratio matches models released before Claude Opus 4.7, such as Claude Opus 4.5, which fit about 750k words in 1M tokens. Claude Opus 4.7 introduced the current tokenizer, the component that splits text into tokens. With it, 1M tokens corresponds to roughly 555k words, or 2.5M Unicode characters. The same document therefore uses more tokens on the current tokenizer. By those approximate ratios, a 150k-word text is around 200k tokens on Claude Opus 4.5 and around 270k tokens on the current tokenizer. Redo your context and cost estimates when you move from a model before Claude Opus 4.7 to one on the current tokenizer.